What should you search for when you suspect a credential landed in a log? A developer at a 3D-printing bureau, whose agents check model files on self-hosted Claude Managed Agents, faces that question while preparing an upgrade.

Environment keys have a recognizable shape: `sk-ant-oat01-...`. If someone gave `cma-server-admin` an environment key in place of an ID, the key might be in the server log. Search the logs for that prefix and replace every key that turns up, since an exposed key keeps working until it is replaced.

A clean log doesn't cover the bureau's second risk. Its own workers use the `srt` sandboxing script, and sandbox code could read the environment key there. The order matters: first set up the script and its policy again from the documentation in the new release's archive, and only then replace the environment key.